# Questions and Answers on the Zoom Video SDK UI Toolkit

The answers reflect the `ui-toolkit/web` reference skill, which ships in the partner-built Zoom plugin of the anthropics/knowledge-work-plugins repository. The UI Toolkit is a prebuilt video interface for web pages.

**What has to be in place first?**
The skill names four prerequisites. You need Zoom Video SDK credentials from the Zoom Marketplace and a modern browser with WebRTC support. You also need JWT generation on a server (the JWT is the signed token for joining a session) and a React version that is compatible with the installed UI Toolkit package. Peer dependencies show which version that is, and React 18 is common.

**Is a build step necessary?**
No. The skill's CDN example loads `videosdk-zoom-ui-toolkit.css` and `videosdk-zoom-ui-toolkit.min.umd.js` from `https://source.zoom.us/uitoolkit/2.3.5-1/`. The page then takes the toolkit from `window.UIToolkit` and calls `joinSession` with `videoSDKJWT`, `sessionName`, `userName` and `features`.

**Can individual parts of the interface be shown and hidden?**
Four components have paired methods, each of which takes a container:

```javascript
uitoolkit.showChatComponent(container);
uitoolkit.hideChatComponent(container);
uitoolkit.showUsersComponent(container);
uitoolkit.hideUsersComponent(container);
uitoolkit.showControlsComponent(container);
uitoolkit.hideControlsComponent(container);
uitoolkit.showSettingsComponent(container);
uitoolkit.hideSettingsComponent(container);
```

**Is there one call that hides every component?**
Yes, `uitoolkit.hideAllComponents()`. Unlike the eight methods above, it is called with no argument.